To understand usage patterns and look into potential issues on `bedrock-mantle`, keep a rolling window of activity logs that covers 30 days or more, as Anthropic advises. The logs that Claude in Amazon Bedrock produces go to two destinations: CloudTrail and CloudWatch. Questions about how data is handled are a matter for Amazon Bedrock, which governs them, and AWS answers them on its "Data protection in Amazon Bedrock" page.